A custom UI for a Zoom Meeting SDK app on Windows should wait until joining and starting meetings works stably with the default, full UI. Projects on a wrapper platform (Web, React Native or Electron) have more to verify, since they need additional runtime and bridge checks. Both pieces of advice appear in step 1 of the "Meeting SDK Windows 5-Minute Preflight Runbook", part of the partner-built Zoom plugin for Claude.